Okta issues the identity tokens at a company that makes a trade-show lead summarizer. Its developer scans the provider choices in the Claude Console, finds no Okta logo, and wonders whether the summarizer must keep its stored key.

It does not have to. In the **Connect workload** wizard for Workload Identity Federation, which gives workloads short-lived Claude API tokens in exchange for a provider's JWT, five providers have their own tiles: GitHub Actions, AWS, Google Cloud, Microsoft Entra ID, and Kubernetes. Each tile prefills the issuer URL pattern and the match fields that the provider's JWTs support. Any other standards-compliant provider, such as Okta or SPIFFE, uses **Custom OIDC**.

After he selects **Custom OIDC**, the wizard asks for the issuer configuration, the match conditions for incoming JWTs, and names for the service account and federation rule that it creates.